**Q: How do I clear the API key out of the terminal I'm in so Claude Code stops picking it up?**

Remove the `ANTHROPIC_API_KEY` environment variable with the command for your shell.

macOS or Linux:

```bash
unset ANTHROPIC_API_KEY
```

Windows CMD:

```cmd
set ANTHROPIC_API_KEY=
```

Windows PowerShell:

```powershell
Remove-Item Env:ANTHROPIC_API_KEY
```

The `unset` command on macOS and Linux is a temporary removal. If the key is saved in a shell configuration file such as `~/.zshrc`, deleting that line is a separate, permanent step. Windows has its own permanent step too, which is deleting the variable from the System Environment Variables settings. Afterward, `/status` in Claude Code shows which authentication method is active.